**Q: Where should the "success" message for Linked billing come from? I'd left it out of our UI, expecting Anthropic's page to handle it.**

Anthropic's page doesn't show one. Linked billing, the beta that lets a customer's Claude organization pay for your app's Claude API usage, ends its approval flow on `auth.claude.com` with the **Link and authorize** button. After that click, the browser returns to your app with no confirmation screen in between.

If you want the customer to see a success message on screen at that moment, put it on the page of your app where they land. Separately, Anthropic emails the customer's Admin and Billing members when the connection is made, but that is an email rather than a screen in the flow.